`ca.crt`, `ca.key`, `ca-pending.crt` and `ca-pending.key` are the keys nulled in the `mcp-tunnel` Secret to delete a setup-created certificate authority (CA) from a Helm install of a Claude Enterprise MCP tunnel. The deletion is permanent, and the server certificate can't be renewed until setup passes, so upgrade immediately at the recorded chart version and digest with no further edit. On Argo CD, start a manual sync in place of the upgrade.

```bash
kubectl -n mcp-tunnel patch secret mcp-tunnel \
  -p '{"data":{"ca.crt":null,"ca.key":null,"ca-pending.crt":null,"ca-pending.key":null}}'

helm upgrade mcp-tunnel \
  oci://us-docker.pkg.dev/anthropic-public-registry/charts/tunnel:<chart-version>@<chart-digest> \
  -n mcp-tunnel \
  -f values.yaml &&
  kubectl -n mcp-tunnel rollout status deployment/mcp-tunnel &&
  kubectl -n mcp-tunnel get pods -l app.kubernetes.io/component=gateway
```